**When `reg-feed-watcher` is meant to run**

The `reg-feed-watcher` skill, part of the regulatory-legal plugin in anthropics/claude-for-legal, names three kinds of occasion for its use. One is a user saying "check the feeds", "what's new" or "regulatory update". Another is a run from the scheduled agent. The third is a user manually pasting a regulatory development to have it classified and diffed. The skill describes its materiality filter as the point of the exercise: "The filter is the value — unfiltered feeds are noise."